**Q: I've been following MCP for a while. Am I right that, before Integrations, Claude only supported it on the desktop through local servers?**

Yes. Until Anthropic introduced Integrations on May 1, 2025, support for the Model Context Protocol (MCP) was limited to Claude Desktop through local servers. MCP is an open standard that connects AI apps to tools and data, and Anthropic launched it in the November before that May announcement. Integrations, Anthropic's way of connecting apps and tools to Claude, removed the local-only limit by allowing Claude to work with remote MCP servers across the web and desktop apps.